**Our `inc-*` channel rule in Claude Tag has a self-hosted environment. Will Claude warn us if some conversation doesn't use it?**

No, Claude posts no notice when it skips the rule. A channel rule picks Slack channels by name pattern, but these conversations don't use its environment:

* Slack Connect channels, which are shared with another company
* Direct messages and group DMs
* Channels where Claude runs with channel-only access because a guest is present

The admin settings may not reveal the skip either. On a channel's **Advanced** tab, the "Currently" line under **Environment** in **Sessions** can name the rule for a Slack Connect or channel-only-access channel even though sessions there don't use it.